Technicians at a repair company search their manuals by part number, and the meaning-based retrieval in their assistant often returns pages about similar parts. The developer knows she needs matching on exact words but has no idea which algorithm to pick.

BM25, short for Best Match 25, is the one taught in the Claude Academy course "Claude with Amazon Bedrock". It is a popular algorithm for lexical search, meaning classic text search for exact keyword matches, in RAG (retrieval-augmented generation) pipelines. It gives higher weight to rare terms and favors text chunks that contain more instances of them.

In the course's design, BM25 works alongside semantic search when precise keyword matching is needed. The developer keeps her embedding-based semantic search for conceptual questions, sends every question to BM25 in parallel, and merges both sets of results.